**Q: I assumed a Claude model name was just a string you paste into the request. Now a teammate is talking about aliases versus snapshots. What should I read?**

There is a page for exactly this, titled "Model IDs and versioning": https://platform.claude.com/docs/en/about-claude/models/model-ids-and-versions. It explains how Claude model aliases work and how pinned snapshots work, and it covers model IDs too, so you and your teammate can settle the terms from one reference.

Keep in mind that the string also depends on the platform. Claude Sonnet 5.5 is `claude-sonnet-5-5` on the Claude API, `anthropic.claude-sonnet-5-5` on Amazon Bedrock, and `global.anthropic.claude-sonnet-5-5` on Amazon Bedrock (bedrock-runtime). For the alias and snapshot question itself, go to the versioning page.